For a local service business, an ad that says "AC quit in the middle of a heat wave" names a real problem, while "HVAC issues" stays broad; likewise a named local group is more direct than "valued customers." Those two moves, identifying the audience in its own words and stating the specific problem, open a four-step pattern that continues with a small, real next step and ends on a single call to action instead of three. The pattern comes from the ad-manager skill in Anthropic's Small Business plugin.